The controller at a parts manufacturer notices that a defect investigation lists what the scrapped parts were worth and how fast a machine runs. She asks whether those figures will reach the buyer.

Under the root-cause-capa skill in Anthropic's Claude for Manufacturing plugin, they should not. Its redaction pass, which turns an internal 8D problem-solving report into a customer version, names two categories that cover her concern. "Cost" means scrap value, rework hours, internal rates and the financial impact of the escape. "Internal process detail" means machine capability, cycle times, yields, and supplier pricing and terms.

The skill's example shows the treatment. In section D2, the internal text "480 parts, $18,400 at standard cost" becomes "480 parts", and the reason recorded is Cost. The affected quantity survives because the customer keeps it; only the money is removed.